Two years after a trial ended, a former participant phones the freezer facility and asks the lab manager to get rid of her samples. He wonders whether the results already obtained from them must go too.

The clinical-trial-protocol skill in Anthropic's anthropics/healthcare repository covers this case in its guidance for protocol Section 10.4. A participant may withdraw consent for future use at any time, and her specimens are destroyed on request. Data already generated from those specimens may be retained.

The same guidance has the protocol specify how long specimens are stored, with examples such as "Specimens stored for up to 15 years" or "indefinitely", and where: a biorepository or a sponsor facility. Participants may be re-contacted for additional studies if they consented to that, and their contact information is kept separately from the specimens.